**Decision guide: picking a window function**

A window function computes a value for each row from related rows defined by an `OVER` clause. The `sql-queries` skill of Anthropic's data plugin (knowledge-work-plugins repository) groups its examples by purpose, so the question being asked points to the expression.

*When rows need a position in an order*, choose a ranking function. The skill lists `ROW_NUMBER()`, `RANK()` and `DENSE_RANK()`:

```sql
ROW_NUMBER() OVER (PARTITION BY user_id ORDER BY created_at DESC)
RANK() OVER (PARTITION BY category ORDER BY revenue DESC)
DENSE_RANK() OVER (ORDER BY score DESC)
```

*For a cumulative or smoothed figure*, aggregate over a frame of rows. A running total starts at `UNBOUNDED PRECEDING`, and the 7-day moving average reaches back six rows from the current one:

```sql
SUM(revenue) OVER (ORDER BY date_col ROWS BETWEEN UNBOUNDED PRECEDING AND CURRENT ROW) as running_total
AVG(revenue) OVER (ORDER BY date_col ROWS BETWEEN 6 PRECEDING AND CURRENT ROW) as moving_avg_7d
```

*If a row must be set beside its neighbor*, use `LAG` for the previous value and `LEAD` for the next:

```sql
LAG(value, 1) OVER (PARTITION BY entity ORDER BY date_col) as prev_value
LEAD(value, 1) OVER (PARTITION BY entity ORDER BY date_col) as next_value
```

*To fetch the first or last status per user*, the skill applies `FIRST_VALUE(status)` or `LAST_VALUE(status)` over `PARTITION BY user_id ORDER BY created_at`, with the full frame `ROWS BETWEEN UNBOUNDED PRECEDING AND UNBOUNDED FOLLOWING`.

*Where the goal is a share*, divide by a window sum. An empty `OVER ()` yields the share of the overall total, and a partition yields the share within a category:

```sql
revenue / SUM(revenue) OVER () as pct_of_total
revenue / SUM(revenue) OVER (PARTITION BY category) as pct_of_category
```